**Clear browsing data in the built-in browser**

**Clear browsing data** signs you out of your sites in the built-in browser, the browser that comes with Claude Desktop. To use it, open the browser panel's **⋮** menu and select **Clear browsing data**. You'll need to sign in to your sites again afterward. The browser in Claude Code may be signed out too.